**Keeping a contract playbook in line with practice**

When what a team actually does drifts from what its playbook says, an agent named `playbook-monitor` proposes updates. When an output falls back on a default worth tuning, the skill that produced it says so. A user can also make the change personally by re-running setup, editing the file, or telling a skill to record a new position. Through these routes the practice profile at `~/.claude/plugins/config/claude-for-legal/commercial-legal/CLAUDE.md` improves with use. It belongs to the Commercial Counsel plugin (`commercial-legal`) in Anthropic's claude-for-legal GitHub repository.